**Q: MCP's SDKs are auto-generated from the spec, right?**

No. The Model Context Protocol (MCP) roadmap of 2026-11-16 states that the SDKs, reference servers and quickstarts are maintained by hand. Deriving more of them from the specification is the goal of the priority area "Improved SDK Developer Experience." The maintainers believe that the specification, together with a human-reviewed conformance test suite, can serve as the source of truth for these artifacts. In that model, both SDKs and examples would be regenerated and revalidated as part of each release rather than repaired after it. The roadmap grants that hand maintenance works, and it presents the new approach as current thinking rather than a firm commitment.